Dx Reporting, a DevExpress XtraReports plugin in the Claude marketplace, includes six skills and one agent. The skills are `devexpress-reports-aspnetcore`, `devexpress-reports-blazor`, `devexpress-reports-core`, `devexpress-reports-winforms`, `devexpress-reports-wpf` and `devexpress-visual-studio-rider-report-design`. The agent is DevExpress Report Designer Expert, which creates and modifies XtraReport layouts in Visual Studio and JetBrains Rider.